**Jeff Rubin on AI as a life skill**

Jeff Rubin, Senior Vice President and Chief Digital Officer at Syracuse University, explained the university's decision to push forward with Claude by saying, "AI is going to be a life skill." In Anthropic's case study he added, "AI isn't just a tool we hand our community, it's a skill we teach them to use well." For Rubin, preparing students to work with AI is as important as any single product the university builds on it.